**Keeping an agent's traffic on one path from a Linux VM**

Priya administers a handful of Linux VMs that run Claude Code sessions for a logistics company, and she wants everything those sessions send out to pass through one machine she controls. That machine is the self-hosted Agent Proxy, in public beta, and the outbound network rule that confines runners to it is the runner egress rule.

For a self-hosted runner that runs directly on the VM, the example rule is an nftables ruleset in the table `inet claude_runner`. Priya saves it as root at `/etc/claude-runner-egress.nft`. The rule needs the `nftables` package and assumes the runner runs as the user `claude`. It doesn't match traffic from containers. Where a network firewall exists outside the VM, that firewall is the main control and the nftables rule is a second layer; without one, it is the only layer.